**"Forming a group" comes before the MCP charter**

"Forming a group" is the Model Context Protocol (MCP) process for starting a working group or interest group, and it is where a group becomes sponsored. Sponsorship under this process is a precondition for submitting a charter, the document that records the group's mission, scope, leadership, membership and operations. A group that has not yet been sponsored is not ready to open the pull request that adds its charter.